Code that worked on Claude Fable 5.1 can break on Claude Fable 5.2 even when the new model ID, `claude-fable-5-2`, is set correctly. Edited conversation history can fail a check and return a 400 error. A switch to another model can drop thinking blocks. The `computer_20251124` computer use tool is rejected outside Amazon Bedrock, and the advisor tool needs a Claude Fable 5.2 or Claude Mythos 5.2 advisor for a Claude Fable 5.2 executor. Those four areas (history edits, model switches, computer use and the advisor model), plus a rerun of your evals, are the five items to review when migrating from Claude Fable 5.1.